# Worked example: a pod delete that hangs on a non-GKE cluster

An administrator runs self-hosted Claude Managed Agents on a Kubernetes cluster other than GKE and suspects that a session's sandbox is compromised. She pauses the session's agent, then targets the pod alone, because `/workspace` goes with the `sandboxclaim` and `sandbox` objects:

```bash
SANDBOX=$(kubectl -n cma get sandboxclaims \
  -l anthropic.com/session-id=sesn_local_011CZkZAtmR3yMPDzynEDxu7 \
  -o jsonpath='{.items[*].status.sandbox.name}')
POD=$(kubectl -n cma get sandbox "${SANDBOX:?}" \
  -o jsonpath='{.metadata.annotations.agents\.x-k8s\.io/pod-name}')
kubectl -n cma delete pod "${POD:-${SANDBOX:?}}" --grace-period=1
```

The second command covers the case where the pod and sandbox have different names.

`kubectl` prints `deleted`, but no prompt comes back. That message precedes the real stop, so the old pod can be running until the command returns. Retrying with `--force` would conceal the pod without stopping it. She presses Ctrl+C, which does not cancel the delete, and goes straight to ending the pod's processes:

```bash
kubectl -n cma exec "${POD:-$SANDBOX}" -c worker -- \
  /bin/sh -c 'kill -KILL -1'
```

The name comes from her own session's lookup, which matters because the same command would end another session's work in that session's pod. Next she lists the pods:

```bash
kubectl -n cma get pods -l anthropic.com/role=sandbox -o wide
```

She reads the status column, since a replacement pod can start and can carry the same name. The pod still shows `Terminating`. She force-stops the session's work item (its entry in the environment's queue) and looks at the node, which is not `Ready`. In that condition the code can run with no time limit.

Unable to wait, she powers off the machine and deletes the node only afterward. The cost is that the node's other pods end, their commands can run again, and all of the node's sessions wait until it is repaired or deleted. She closes by revoking and replacing credentials.